**Answering Zoom RTMS heartbeats on both sockets**

Heartbeats in Zoom RTMS start from the server side. Whether the ping arrives on the signaling socket (control plane) or the media socket (data plane), it is `msg_type` 12, and the client replies with `msg_type` 13. The partner-built Zoom plugin in anthropics/knowledge-work-plugins labels the ping `KEEP_ALIVE_REQ` and the pong `KEEP_ALIVE_RESP` in its manual WebSocket example, which handles the heartbeat separately on each connection. Its media handler replies on the media socket:

```javascript
const mediaWs = mediaConnections.get(streamId);
if (mediaWs) {
  mediaWs.send(JSON.stringify({
    msg_type: 13,               // KEEP_ALIVE_RESP
    timestamp: msg.timestamp
  }));
}
```